An IT analyst at a community college has a Slack workspace ID beginning with `T` and wants a quick listing of that workspace's channels in Claude Tag, without writing paging logic.

The Python SDK for the Claude Tag API does this in a few lines. The API is in beta and available to Claude Enterprise organizations only, and reads need an Enterprise Admin API key with the `read:claude_tag` scope, here taken from `ANTHROPIC_API_KEY`.

```python
client = anthropic.Anthropic()

channels = client.beta.organization.claude_tag.slack_channels.list(
    slack_workspace_id="T01ABCD2EFG"
)

for channel in channels:
    print(f"{channel.id}: {channel.slack.channel_id}")
```

As a query parameter, `slack_workspace_id` takes Slack's own workspace ID. The `for` loop fetches more pages automatically as needed. Each printed line shows the ID that the API issues (starting `slch_`), then Slack's own channel ID (starting `C` or `G`).